**Secrets, certificates and logs in a Helm-deployed MCP tunnel**

Several Helm failures of a Claude Enterprise MCP tunnel trace back to Kubernetes Secrets or to a configuration value, and each leaves its evidence in a particular place. The commands below assume the install name `mcp-tunnel`. Research preview tunnels in claude.ai are covered only from release 3.0.0.

**The `mcp-tunnel` Secret.** It can hold a certificate authority (CA) that the tunnel already has. For that reason, keep both the Secret and its namespace when an install fails with a hook error. Fix what `kubectl -n mcp-tunnel logs job/mcp-tunnel-setup` reports, or what `kubectl -n mcp-tunnel describe pod <pod>` names if the Job's pod never started, and then rerun setup.

**The connect token Secret.** The value `tunnel.connectTokenSecret` has to name a Secret with a key called `connect-token`. Verify this when a new pod shows `CreateContainerConfigError`.

**The server certificate's Secret.** A new pod waiting at `Init:0/1` prompts a check for this Secret and its keys. If anything is absent, run setup again or recreate `tunnel-tls`.

**Errors at initialization.** The statuses `Init:Error` and `Init:CrashLoopBackOff` are explained by the `check` container:

```bash
kubectl -n mcp-tunnel logs <pod> -c check
```

A certificate error there leads to the causes of `tls handshake failed`. Any other error names a value to correct, after which you apply the change.

**Plain `CrashLoopBackOff`.** This status needs both of these logs:

```bash
kubectl -n mcp-tunnel logs <pod> -c tunnel-client --previous
kubectl -n mcp-tunnel logs <pod> -c mcp-proxy --previous
```

Correct the value that the error identifies and apply the change.